Wen maintains a gateway that validates tool definitions before forwarding them to Claude Platform. A teammate's request was blocked by the gateway because it listed a caller value with a 2026 date that Wen's hard-coded list didn't include.

The field is `allowed_callers`, an optional array on beta Messages API (`POST /v1/messages`) tool definitions such as `bash_20241022` and `web_fetch_20250910`. It accepts four values: `"direct"`, `"code_execution_20250825"`, `"code_execution_20260120"` and `"code_execution_20260521"`. A definition using it looks like this:

```json
{
  "type": "web_fetch_20250910",
  "name": "web_fetch",
  "allowed_callers": ["direct", "code_execution_20260521"]
}
```

Wen should extend the gateway's list to all four strings, require an array rather than a single string, and let definitions through when they omit `allowed_callers`, because the field is optional.